Changing a single item in an AI governance practice profile, such as the escalation contacts, the risk posture or a use-case registry entry, does not require repeating the full cold-start interview in which AI Governance Legal learns a user's practice. This Claude marketplace plugin provides a guided way to make that one edit. The skill for doing so is called customize.